A one-shot operation usually needs no helper, and the code around a bug fix needs no cleanup, yet Claude Fable 5 may tidy or refactor unasked at higher effort settings. Tell it to do the simplest thing that works well, to skip designs for hypothetical future needs, and to validate only user input and external APIs. Further wording for this scope-limiting prompt:

```text
Don't add features, refactor, or introduce abstractions beyond what the task requires.
Don't add error handling, fallbacks, or validation for scenarios that cannot happen.
Don't use feature flags or backwards-compatibility shims when you can just change the code.
```